The Executive Summary in the portfolio-rebalance-review skill of Anthropic's Claude for Financial Advisors plugin is three or four sentences written for the advisor. It says where the household stands against its reference and names the one or two differences that matter most. Each difference is framed as within or outside that reference, never as good or bad. When a figure has no reference to be measured against, it reads "no stated reference on file", and the words "typical" and "high" are not used for it.